# Review notes: a `config.yaml` for the MCP tunnel proxy

A teammate submitted this file for a Compose deployment of MCP tunnels on Claude Platform (research preview). In Compose, the tunnel proxy reads `/etc/mcp-gateway/config.yaml`. A Helm deployment would carry the same settings under `gateway.config.*`, which populate the rendered ConfigMap.

```yaml
listen_addr: "0.0.0.0:8443"
tls:
  cert_file: /certs/server.crt
routes:
  - wiki: https://10.0.4.12/mcp
```

**1. `tls.key_file` is missing.** The required fields are `listen_addr`, `tls.cert_file`, `tls.key_file` and `routes`. Omitting `log_level` and `shutdown_timeout` is fine, since they default to `info` and `30s`.

**2. `routes` is written as a list.** The field is a flat `map[string]string`, so the leading dash has to go.

**3. The upstream value has a path and no port.** The only accepted shape is `scheme://host:port`, and the port is mandatory. A path makes config load fail with `invalid upstream (must be scheme://host:port)`.

**4. `wiki` is a bare subdomain, but `tunnel_domain` is empty.** With no `tunnel_domain`, keys must be exact full hostnames. Set it to the base domain assigned to the tunnel, and the proxy strips that suffix from incoming hostnames during lookup.

**5. The `https://` upstream has no trust anchor.** At least one of `upstream.tls.ca_file` or `upstream.tls.include_system_cas` must be set. The first has no default and the second defaults to `false`.

The corrected file, with a placeholder domain:

```yaml
listen_addr: "0.0.0.0:8443"
tunnel_domain: tunnel.example.com
tls:
  cert_file: /certs/server.crt
  key_file: /certs/server.key
routes:
  wiki: https://10.0.4.12:443
upstream:
  tls:
    ca_file: /certs/internal-ca.pem
```